**Q: I assumed a rate limit group in a Claude workspace is either fully customized or fully inherited. Can my dashboard label each group with one or the other?**

No, label each limiter instead, because one group entry can mix both. When you call the Rate Limits API's workspace list endpoint with `include_inherited=true`, an entry's `limits[]` contains every limiter type the organization has a value for on that group, along with any type the workspace overrides. A type is never repeated. It carries the workspace's override if one is stored, and the organization's value if not.

For example, a Claude Opus 5.5 group entry can report `requests_per_minute` at 1000 from a workspace override next to `output_tokens_per_minute` at 800000 inherited from the organization.